A climbing-gym app has a coaching agent on Claude Managed Agents on Amazon Bedrock, defined in Terraform. To give it continuity, the backend pastes each member's route history into the first message of every conversation. The developer wants the agent to work from a memory store and drop the pasting.

With the Anthropic Terraform provider (in beta) configured for `platform = "bedrock"`, an agent can use a memory store once its `tools` include this entry:

```hcl
{ memory_toolset_20261030 = {} }
```

The tool type is the key, and here the value is an empty object. Entries in `tools` follow that type-keyed pattern, also seen in `{ agent_toolset_20260401 = {} }`, so a tool definition copied from a Claude API request body may not have the right shape. On this platform, only the provider's Amazon Bedrock types may be used.